A "quality not checked" label follows an unverified Claude API latency change wherever the change is recorded: on the diff, in the report and in any commit message. It signals that no eval has confirmed the answers held. The label does not block a release, because shipping an unchecked change is the developer's decision. It comes with a second rule about numbers: seconds are quoted as a gain only when they were actually measured.